`cache_read_input_tokens`, the count of tokens retrieved from the prompt cache, may stay at zero on Claude API calls that were expected to hit. One response is to go down the manual checklist, comparing cached sections, marker positions and request settings. A faster route is to let the API set one request against the request before it and name the part of the prompt that differs. That capability is called cache diagnostics, and it automates many of those manual checks.